**`auto_stop=False` with the environment poller (Anthropic Python SDK)**

`auto_stop=False` is the setting to use when you iterate `client.beta.environments.work.poller(...)` yourself and pass each claimed item to the worker's `handle_item`. The reason is that `handle_item` stops the work item itself. With the yielded `work` object in hand, supply its values explicitly instead of relying on environment variables. Both the poller and the worker are beta and async only.

```python
await client.beta.environments.work.worker(workdir="/workspace", tools=tools).handle_item(
    work_id=work.id,
    environment_id=work.environment_id,
    session_id=work.data.id,
    environment_key=environment_key,
    work_secret=work.secret,
)
```

Here `tools` is your tool list and `environment_key` is the self-hosted environment's key.